Serving API calls and attributing usage to a subscription are handled by separate services in Claude Models on Google Cloud (Anthropic managed), and each project that makes calls needs both enabled. Usage is tied to your subscription by the Marketplace service `anthropic-managed-claude.cloudpartnerservices.goog`. The API itself and the IAM permission definitions come from another service, whose absence makes calls fail: `claude.googleapis.com`.